**Must both EFS storage settings be filled in on day one?**

*There are two storage fields and I only understand why we need the first.*

Only **Sealed Safety Data storage** is mandatory for Enterprise Frontier Safeguards (EFS, in beta on Claude Platform). The second field, **Safety Case and Transcript storage**, is optional, and you can select your bucket there during setup or later. It sets where Anthropic sends Transcripts and Safety Cases for your team to read.

Think before postponing it. While the setting stays at **Not copied to your storage**, your team gets Safety Cases only if your organization has access to the Safety Cases API. Anthropic Human Review is always off with EFS, so reviewing those cases falls to your organization.